`"drop_block"`, as the value of `thinking.block_binding.prefix_mismatch_behavior`, discards the thinking blocks affected when a remote MCP server's tools change. It serves multi-turn code that uses Claude's MCP connector (beta) outside the Claude API and Claude Models on Google Cloud (Anthropic managed), where the pinning beta `mcp-client-2026-09-15` is not offered. Such a change can otherwise produce a 400 on Claude Opus 5.6, Claude Sonnet 5.6, Claude Fable 5.2 and Claude Mythos 5.2. The setting requires beta `thinking-binding-controls-2026-08-01` and works only where the platform offers it.